Sandboxes are already down at an aquarium-supply shop that's returning its product-advice agents to an earlier version on Kubernetes. The developer had been planning a fixed `sleep` to give the main service time to exit.

A rollback of self-hosted Claude Managed Agents stops the servers with two commands. The first scales the server Deployment to zero replicas. The second waits, for up to 90 seconds, until the server pods are deleted:

```bash
kubectl -n cma-server scale deployment/$server --replicas=0
kubectl -n cma-server wait --for=delete pod -l anthropic.com/role=server --timeout=90s
```

`$server` is a shell variable set beforehand to the server Deployment's name. This step follows stopping each environment's dispatcher (the component that manages sandboxes) and sandbox pods, and it comes before deploying the old server chart.